**Ranking our MCP tunnel secrets by risk. Where do the two tokens land?**

We have a connect token and a setup token on Claude Enterprise and I can't tell how they interact.

**Answer:** Rank the pair far above a lone connect token. Someone with only the connect token (the credential the tunnel client authenticates with) can divert requests to a tunnel client they run, and those requests can fail. They still can't read the contents, because the TLS session from Anthropic to your proxy covers them. Add the setup token and things change: the attacker can add their own certificate authority, run a proxy Anthropic trusts, and read your requests. Revoke the setup token once setup is finished, whether you installed with Helm or Docker Compose.